"Performance Notes" is the heading of a sample block that Anthropic's "The Complete Guide to Building Skills for Claude" offers against model "laziness," one listed cause of a skill loading without its instructions being followed. The block supplies explicit encouragement:

```markdown
## Performance Notes
- Take your time to do this thoroughly
- Quality is more important than speed
- Do not skip validation steps
```

The guide adds a caveat: putting this text in user prompts is more effective than putting it in SKILL.md.